# How to give a Claude Code plugin monitor its paths and settings

A monitor is a shell command that Claude Code runs as a persistent background process, declared under `experimental.monitors` in the plugin manifest. These steps set up one that reads project config and keeps a cache.

**1. Pass paths as arguments.** Path variables resolve anywhere in a monitor's `command` but aren't exported to its process. Wrap each in double quotes so paths with spaces stay whole.

```json
{
  "experimental": {
    "monitors": [
      {
        "name": "deploy-status",
        "command": "\"${CLAUDE_PLUGIN_ROOT}\"/scripts/poll-deploy.sh \"${CLAUDE_PROJECT_DIR}\" \"${CLAUDE_PLUGIN_DATA}\"",
        "description": "Deployment status changes"
      }
    ]
  }
}
```

**2. Read project files from the first argument.** `${CLAUDE_PROJECT_DIR}` is the project root, the right base for scripts and config files that live in the project.

**3. Write the cache under the second argument.** `${CLAUDE_PLUGIN_DATA}` becomes `~/.claude/plugins/data/<id>/`, where `<id>` is the plugin identifier with anything besides letters, digits, `_` and `-` swapped for `-`. The first reference creates the folder, and plugin updates leave it intact. It is also the place for generated code and dependencies like `node_modules`. Uninstalling the plugin's only remaining installation removes the folder by default, and `--keep-data` is one of the cases that preserve it.

**4. Don't expect `userConfig` values.** Settings that the user entered when enabling the plugin can't reach a monitor through Claude Code. Writing `${user_config.api_endpoint}` in `command` makes the monitor fail with an error, and the `CLAUDE_PLUGIN_OPTION_<KEY>` variables that hooks get are absent from monitor processes. The script has to obtain such a value itself.